# Supersurf: A Briefing on the Claude Marketplace Plugin

Supersurf is a plugin in the Claude marketplace for people planning time in the water. Its listing on claude.com sums it up in one line: "Where and when to surf: forecasts, tides, spots and surf schools."

**Maker and categories.** The developer behind Supersurf is named "system operator". The marketplace files the plugin under two categories, Travel and Trips.

**Developer tier.** Each of these details sits beside a developer tier, and Supersurf's tier is Verified. The marketplace defines the label this way: "Verified plugins come from developers whose identity Anthropic has verified." In Supersurf's case, that means Anthropic has verified the identity of system operator, the developer that made the plugin.

**Contents.** Two components are included in the plugin:

1. A connector, also called Supersurf, which connects to `mcp.supersurf.app`.
2. A component named `supersurf-forecast`.

The name Supersurf therefore refers to two things on the listing. It is the name of the whole plugin, and it is also the name of the connector inside the plugin. The second component carries its own hyphenated name, `supersurf-forecast`.

**Adding it.** The Supersurf listing, at https://claude.com/marketplace/plugins/supersurf, has an "Add to Claude" link that opens in a new tab.